**I'm on my company's Team plan and plan to delete my Claude account. Will that remove what Claude Tag has from my Slack DMs?**

It won't. On Team and Enterprise plans, deleting your individual Claude account doesn't remove the Claude Tag data your organization holds about you. That includes your direct-message conversations with Claude, the notes saved for them, and the link between your Slack and Claude accounts. Claude simply stops responding to you.

If you want the link and its tokens removed, select **Disconnect** in the Claude app's **Home** tab in Slack before you delete the account. That step doesn't delete the conversations or notes, which go with the workspace.